**Receiving and answering a wait call**

A wait call, Claude's use of the wait tool for async tools on the Claude API, reaches you the way any application-run tool call does. The response's `stop_reason` is `tool_use`, and it contains a block like this:

```json
{ "type": "tool_use", "id": "toolu_02", "name": "wait", "input": { "timeout_seconds": 120 } }
```

Reply in the next `user` message with an ordinary `tool_result`, which can't be a running result (`"status": "running"`). Late results, meaning output from earlier async calls, go in that same message.